# From user stories to tool types: sprint notes for a documentation bot

The bot is built on the Claude API. Each story below maps to the `type` string of an Anthropic-provided tool.

**Story 1: filter web content dynamically.** Dynamic content filtering arrived in `web_search_20260209` and `web_fetch_20260209`, as an addition over `web_search_20250305` and `web_fetch_20250910`.

**Story 2: skip the cache when fetching a page.** The cache-bypass option for web fetch was added in `web_fetch_20260309`.

**Story 3: control response inclusion.** That capability comes with `web_search_20260318` and `web_fetch_20260318`. The older web versions are still current, so we change a `type` only when a story needs what the newer one adds.

**Story 4: call tools from sandbox code.** Programmatic tool calling from within the sandbox was added in `code_execution_20260120`. The later `code_execution_20260521` states the per-cell time limit in the tool description, and both remain current. We avoid the legacy `code_execution_20250522` because it handles Python only; Bash and file operations came with `code_execution_20250825`.

**Story 5: edit Markdown files in our repository.** The text editor is a client tool, so our code performs the edits. Its version follows the model and not a feature: `text_editor_20250728` for Claude 4 and later models, `text_editor_20250124` for earlier ones.

**Story 6: try the advisor tool.** This is a server tool declared as `advisor_20260301`. The ticket includes adding the beta header `advisor-tool-2026-03-01`, which the tool requires.